**Sending a teammate to a new session on a remote host**

Suppose you want colleagues to land on Claude Desktop's new-session page for a particular remote machine, where Claude Code will run over SSH. You can share a link for this, provided that each recipient has Claude Desktop v2.110.0 or later. Build it from `claude://code/new` and put the machine's host in the `ssh_host` parameter, as in `claude://code/new?ssh_host=dev.example.com`. A link of this form is an SSH link, and the recipient still has to confirm before Desktop picks that connection.